`GET /v1/organizations/analytics/usage` returns usage data on Claude Platform on AWS and requires the `ListAccountUsage` IAM action. Its sibling, `GET /v1/organizations/analytics/cost`, returns cost data and requires `ListAccountCost`. In CloudTrail, where each route has an event type of Data or Management, both are Data events. The shared `/v1/organizations` prefix is misleading here, since the workspace routes under that same prefix are logged as Management events.